# Worked example: reviving an MCP tunnel install after months of disuse

An engineer inherits a Helm install of a Claude Enterprise MCP tunnel and brings it back.

**First error.** The tunnel client logs `is below minimum supported version`. A research preview tunnel on a release before 3.0.0 would need the upgrade from research preview. This tunnel's page in claude.ai has a **Connect tokens** section and no **Beta** badge or **Beta token**, so the engineer upgrades to the latest release.

**Second error.** Helm stops with `chart reference digest mismatch` and prints the registry's digest. The engineer leaves that value alone, since it might belong to a replaced chart, and compares the command with the MCP tunnel releases page. The version and digest come from different releases, and correcting that resolves it. Had both been right, the next step would have been to contact the Anthropic account team; an urgent change could have gone ahead meanwhile with `:<chart-version>` removed from the chart address and the verified digest kept.

**Third error.** The client now logs `invalid credential`, which has five possible causes:

1. The connect token belongs to another tunnel.
2. The tunnel ID differs from the tunnel's page.
3. The tunnel is archived.
4. It's a research preview tunnel for chart 2 or earlier, marked "This is a beta tunnel".
5. The plan or compliance configuration rules out tunnels.

The fifth cause would go to the account team. Here the third applies: a colleague doing cleanup has just archived the idle tunnel. Archiving can't be undone, so the engineer creates a new tunnel with the Helm setup.